**Matching outputs to calls when Claude requests several tools**

A Claude API response may contain more than one tool call, so each result needs a way to point at the call it belongs to. Pairing is done by ID. Your code runs the tool given in a `tool_use` block's `name`, hands it the `input` object (which follows that tool's `input_schema`), and copies the block's unique `id` into the result:

```json
{
  "type": "tool_result",
  "tool_use_id": "toolu_01A09q90qw90lq917835lq9",
  "content": "15 degrees"
}
```

The copied value goes in the `tool_use_id` field.